**Spotting full hook slots and unreported failures**

An operator of a Claude Code self-hosted runner may need to know when no `spawn-runner` hook slot is free, or when a failure never made it to Anthropic because it could not be reported. Version 2.1.348, dated December 15, 2026, made both conditions observable. The feature that exposed them was a set of new orchestrator metrics.